Quartr's plugin in the Claude marketplace, which offers financial data for company research, lists seven watchlist tools. Two are named for retrieval: `list_watchlists` and `get_watchlist`. Three are named for managing a watchlist itself: `create_watchlist`, `rename_watchlist` and `delete_watchlist`. The remaining two, `add_to_watchlist` and `remove_from_watchlist`, are named for changing what a watchlist contains.